**`invalid_grant` at the Claude Platform OAuth token endpoint**

`invalid_grant`, returned during the code exchange in Claude Platform OAuth (beta), has these causes:

- The authorization code expired or was already used.
- The person who approved has signed out.
- The code doesn't match the `redirect_uri` or the PKCE `code_verifier`. A mismatch uses up the code.
- The customer approved again with the same scopes while their connection has a refresh token.

The error isn't limited to code exchanges, since a refresh can return it too.